**Selecting one day of user activity**

To get per-user activity for exactly one day from the Claude API, a Claude Enterprise organization passes that day as a UTC calendar date in YYYY-MM-DD form, with 2026-01-01 as the earliest allowed value. The query parameter for this on List User Activity is `date`, and it is optional. It must not appear together with `starting_date`, which requests a range of days instead. The API key needs the `read:analytics` scope.

```http
GET /v1/organizations/analytics/users?date=2026-01-01
```